Can internal tooling, instead of a person, control which GitHub repositories Claude works with from Slack? For Claude Enterprise organizations it can, and no other organizations have the option. Claude's repository access in Slack can come from a Claude Tag Bundle, and your systems can fetch a Bundle's repositories and overwrite them team by team. The interface for this is the Claude Tag API, currently a beta feature whose beta header is `experimental-claude-tag-2026-10-21`.